**Who issued the authorization server's certificate?**

That question decides the TLS change for an `https://` route to an OAuth authorization server in a Claude Enterprise MCP tunnel. A private certificate authority (CA) that isn't in the proxy's image has to be placed in a bundle mounted in the proxy's container, alongside the CAs already there; the bundle is named by `upstream.tls.ca_file`. A public CA, or a CA you already added to the proxy's image, calls for the value `true` on `upstream.tls.include_system_cas`.